# Case study: moving a planned bucket to `us-east5` before it is built

A platform team registered a Google Cloud Storage bucket for customer-owned storage, part of the Enterprise Frontier Safeguards beta. Registration created an External Storage, Anthropic's record of the bucket, and nothing in Google Cloud. The team had picked a region from the **Google Cloud region** list in the Claude Console's **Connect storage** dialog, so the choice was valid, though it wasn't `us-east5`.

An engineer defended the choice by saying it would bring Claude's inference closer to their services. That reasoning doesn't hold. The region sets where the cloud provider stores the bucket's objects, and it moves neither model inference nor Anthropic's processing of the data. Anthropic reads and writes the bucket from `us-east5` and recommends that region, while another one can affect network transfer costs. The team decided to switch.

Changing a `provider_config` field before any workspace uses the bucket means deleting the record and registering again. In the Python SDK:

```python
client = anthropic.Anthropic()

deleted = client.beta.organization.external_storage.delete(
    "estrg_01SDCCSbTxrXDpWc1phhtcfK"
)

print(f"id: {deleted.id}")
```

No workspace had ever used the record and its status was `pending_configuration`, so Anthropic deleted it immediately. An `available` record qualifies as well. A delete leaves any bucket and Anthropic's grants in the project.

Two values of `error.details.error_code` could have blocked the call:

- `external_storage_in_workspace_policy`: the organization's policy names the bucket. Taking it out of the policy in the Claude Console and resending clears this.
- `external_storage_in_use`: a workspace has used the bucket. The status then stays `active` or `draining` even once every workspace is detached, and the next step is the Anthropic account team.

The team registered again with `"region": "us-east5"`.